The Zoom plugin, a partner-built Claude plugin in Anthropic's knowledge-work-plugins GitHub repository, includes a Meeting SDK skill with an iOS file titled "iOS High-Level Scenarios". That file describes three kinds of iOS app. Scenario 1 is a telehealth client app, Scenario 2 is an internal host app, and Scenario 3 is a branded custom in-meeting experience. Its path is `partner-built/zoom-plugin/skills/meeting-sdk/ios/scenarios/high-level-scenarios.md`.